**What models does Anthropic have in the Claude lineup?**

Anthropic's July 24, 2026 article "Claude models explained: choosing the best model for your use case" described the Claude model family as four names: Fable, Opus, Sonnet and Haiku. Each one balances intelligence, speed and cost differently, and the article said that choosing well means matching the model to the job.

In brief, Fable is the general-public package of Mythos, Anthropic's most capable class. Opus is meant for reasoning-intensive enterprise tasks, Sonnet is the versatile class for everyday tasks, and Haiku is the lowest-cost and fastest class.